**Handling constraints the Claude API does not accept**

A JSON schema can contain features that the Claude API rejects with a 400 error when it is used for structured outputs, the stable feature that holds Claude's answer to a schema. Editing the schema by hand is one remedy; letting an SDK transform it is another. In Rust, for instance, `anthropic::json_schema::transform()` relocates unsupported constraints into the descriptions of fields. Developers working in Java, PHP, or Ruby have helper options for their languages as well. Claude Platform groups this schema transformation and those language options under the name structured outputs SDK helpers.